A spreadsheet of house rules circulates at a video-editing software company: which Claude models staff should pick, which projects carry restrictions, and what hours use is expected. Nothing enforces it, so a developer is asked to turn it into code.

A policy engine built on Inference hooks does this for a Claude Enterprise organization. When a user submits a prompt, Anthropic sends the transcript to the organization's AI security server, an HTTPS service that the developer builds, and waits for a verdict. A denied request never reaches the model.

The spreadsheet's three columns match example rules for such an engine: model allowlists, project-scoped restrictions and working-hours controls. The server returns `{"action": "allow"}` when a request passes, or denies it with an explanation in `deny_reason`. It can't alter a request, since verdicts are allow or deny only. Claude Platform organizations (API access) are out of scope.